At a print shop, Claude Sonnet 5.5 on Amazon Bedrock operates an aging layout program on screen to queue customer jobs. The owner's developer points the same code at Claude Opus 5.6 and gets a 400 error.

The code declares the `computer_20251124` version of the computer use tool. Claude Opus 5.5 and Claude Sonnet 5.5 accept it on Amazon Bedrock, but Claude Opus 5.6 rejects it there and requires a toolset. The fix has three parts:

1. Declare the toolset, with no `name` or display dimensions:

```json
{"type": "computer_toolset_20260801"}
```

2. Drop the earlier version's beta header.
3. Update the agent loop. It handles every `tool_use` block in a turn, because Claude Opus 5.6 can send several actions at once. It reads the action from each block's `name` rather than `input.action`, and it echoes each block's `toolset_name` on the matching result.